A second look is a system prompt pattern for dynamic workflow runs in Claude Managed Agents (beta): another agent reviews each item that a first agent processed. It fits when a miss is costly, meaning the user stresses accuracy or completeness, or the job is a review, an audit or research. For contracts, the prompt lines read:

```text
In a run, use one agent per contract. Then have a second agent review every contract, not only the flagged ones, and look for what the first one missed. Anything that fails review is redone and reviewed again.
```